To see what Anthropic has done with its encryption key, an organization checks the audit logs of its cloud provider. Each operation Anthropic carries out with the key shows up there; a key provisioned in Google Cloud KMS, for example, has its operations recorded in Google Cloud's audit logs. This logging is part of customer-managed encryption keys (CMEK), the Claude feature through which eligible Enterprise and Claude Platform organizations supply their own key for encrypting certain data.